Orders at Dele's furniture workshop are numbered like `ORD-2026-0031`, but staff say "order 31," and his assistant on the Claude Messages API sometimes hands his code the short form. He wants to show Claude a few correct calls.

The optional `input_examples` part of a tool definition, the JSON block describing a tool, does this. It shows Claude what a good input looks like, such as a full order number.

```json
"input_schema": {
  "type": "object",
  "properties": {
    "order_id": {
      "type": "string",
      "description": "Full order number in the format ORD-YYYY-NNNN."
    }
  },
  "required": ["order_id"]
},
"input_examples": [
  {"order_id": "ORD-2026-0031"},
  {"order_id": "ORD-2025-0412"}
]
```

One rule applies: each example must be valid against `input_schema`, or the API returns a 400 error. An example such as `{"order_id": 31}` puts a number where the schema declares a string, so Dele checks every example against his schema before sending the request.